An early-stage product, a feature backlog that needs quick prioritization, or a team without enough data for RICE scoring (Reach, Impact, Confidence, Effort) can use a simpler method from the roadmap-update skill in the Product Management plugin of anthropics/knowledge-work-plugins. Three ratings from 1 to 10 are multiplied together: the effect on the target metric, the confidence in that impact estimate, and the ease of implementation. Because ease is the inverse of effort, easier items rate higher. The product, Impact x Confidence x Ease, is the ICE score.